A build engineer wants his own script to run at fixed moments while teammates use Claude Code, for instance whenever a file is edited or a session begins, without depending on Claude remembering to do it.

Claude Code offers hooks for this. Hooks are user-defined commands, HTTP endpoints or LLM prompts that fire on specific events in Claude's lifecycle, such as file edits, tool calls or session start. Tying an action to an event gives more deterministic control over Claude's behavior. There are three places to register one: `settings.json`, managed policy settings, or the frontmatter of a skill or agent. The engineer can define his script as a command hook, tie it to the file-edit or session-start event, and register it in `settings.json`.